An engineering manager audits her team's Claude Code cloud environment. Its network access is **Limited**, the **Allowed domains** field holds two hosts, and yet a `curl` command in a session reaches a third company host that is neither listed there nor a package registry.

One place for her to check is **Organization settings > Claude Tag** (claude.ai/admin-settings/claude-tag). Domains that an organization allows in the **Everywhere** settings on that page are reachable from Claude Code cloud sessions through the agent proxy, the proxy that carries requests from commands such as `curl`. This path doesn't go through the session's network allowlist, so it works whichever level the environment uses, whether **None**, **Limited**, or **Full**. A complete picture of what sessions can reach therefore includes the **Everywhere** domains along with the environment's own list.

This route exists only outside the unified HIPAA configuration.